An identical Claude API configuration can produce different scores on different runs, and the cases it fails can differ too. Haiku 4.5, for example, passed 7 of 10 insurance claims in one run and 4 of 10 in another in the Claude Cookbook cost optimization guide (August 9, 2026), with nothing changed between them. To reduce that variance when judging a model and effort combination, evaluate each configuration over multiple trials; the guide ran two per configuration.